**An MCP server that connects but lists no tools**

Connecting and listing tools can have different outcomes for an MCP (Model Context Protocol) server in Claude Code: the connection can succeed while the tool listing fails. To find out what went wrong, ask for the error detail, replacing the placeholder with the server's registered name:

```bash
claude mcp get <name>
```

You can recognize this condition in the output of `claude mcp list`, where the affected server is marked `! Connected · tools fetch failed`.